Per-cloud branching on the beta value is unnecessary when a shared client redeems refusal credit tokens. Picture a service that routes some traffic through Amazon Bedrock and the rest through the Claude API: both routes can use the same constant, on the original Messages API request and on the retry to the second model. The constant to choose is `fallback-credit-2026-07-01`, which all seven supported platforms list for the fallback credit beta. Adding it only to the retry isn't what the feature asks for, since the first request should carry it too.